The Compliance API has a group of endpoints that retrieve and delete claude.ai chats, uploaded files, projects and project attachments. Only Claude Enterprise organizations can use them. Compliance reviewers rely on this group for eDiscovery (electronic discovery) exports, for data loss prevention (DLP) enforcement and for account-deletion responses. Session transcripts from apps such as Cowork and Claude Code fall outside the group and are handled separately, under session transcript retrieval.